Project tags, in beta on Claude Enterprise plans, allow up to 16 tags on one project. A tag is a reporting category and a value is the code set under it. A project gets more than one tag by using separate categories, such as `cost_center` and `client_matter`. Each tag holds a single value per project, so a project's spend can't be split across two values of the same tag.